**Q: I'm estimating effort for two install paths of a Claude Platform MCP tunnel. Which jobs land on me in each?**

Both paths of this research preview feature need the same three jobs done: obtaining the tunnel token, generating a certificate authority (CA) plus a server certificate, and registering that CA. The difference is who does them.

With programmatic access, the setup component (the `setup` service in the Docker Compose file) uses Workload Identity Federation to fetch the token, generate the CA and server certificate, and register the CA with Anthropic.

In the manual flow all three are yours. You begin with a tunnel created in the Claude Console, copy its token from there, generate the CA and server certificate, and register the CA in the Console. The host also needs `openssl` 1.1.1 or later.